Porting structured outputs code to Java from TypeScript, C#, Go or PHP changes how the schema is handled. The helpers in those four Claude SDKs transform the schema built from your type (in Go, using a struct this way is in beta). Java does no such transformation. If the schema derived from your class carries constraints that the Claude API does not support, they are rejected by the local validation that the Claude Java SDK applies to classes given to `outputConfig()`.